**Shape of `notifications/tasks/created` (MCP SEP-1686)**

`notifications/tasks/created` tells a requestor that a new task is ready for polling in SEP-1686 (Tasks), a Model Context Protocol proposal created 2025-10-20. Its params are empty apart from `_meta`, where the `modelcontextprotocol.io/related-task` key conveys the task ID.

```json
{
  "jsonrpc": "2.0",
  "method": "notifications/tasks/created",
  "params": {
    "_meta": {
      "modelcontextprotocol.io/related-task": {
        "taskId": "786512e2-9e0d-44bd-8f29-789f320fe840"
      }
    }
  }
}
```

This format belongs to the experimental tasks feature of the `2025-11-25` specification, which SEP-1686 preserves as a historical record.